**I thought the one-hour prompt cache in Claude Code was for subscribers only. I sign in with an API key, so am I stuck at five minutes?**

No. Only the *default* of one hour is limited to Claude subscriptions within plan usage. If you sign in with an API key or use a cloud provider, set `promptCacheTtl` to `1h`, and the main conversation gets a one-hour cache. The setting requires Claude Code v2.1.242 or later.

That change covers the main conversation alone. Requests outside it, such as subagents and compaction, stay on the five-minute default until you choose a time to live (TTL) for that bucket too, through `subagentPromptCacheTtl`. The one-hour TTL charges a higher rate for cache writes, and on Amazon Bedrock its availability varies by model.